**`BASH_DEFAULT_BACKGROUND_TIMEOUT_MS`**

`BASH_DEFAULT_BACKGROUND_TIMEOUT_MS` is an environment variable introduced in Claude Code 2.1.336. It lengthens the default time limit of shell commands that run in the background, and it is meant for two kinds of session: Agent SDK sessions and cloud sessions. Its reach stops at background commands, because the timeouts for foreground commands are left alone by this variable.